Yuki works half in product and half in customer support, so she belongs to both groups. The product team's permissions include memory across conversations and the support team's don't. Her administrator wonders which one counts.

In a Claude Enterprise organization, once a feature is enabled at the organization level, a member has it if any of their custom roles grants it. Yuki's member role is set to "Custom," and the product role grants Memory, so she has Memory even though the support role doesn't include it.

One level remains. A feature granted at the role level is available unless the member has disabled it in their own settings. If Yuki reports that memory isn't working, the administrator should ask her to check whether she turned it off herself.